**Chat and Claude Cowork compared**

Austin Lau, growth marketing lead at Anthropic, set out in June 2026 how he divides work between Claude's chat and Claude Cowork, a workspace in the Claude desktop app. He assigns a third workspace, Claude Code, to developers building and shipping software.

| | Chat | Claude Cowork |
|---|---|---|
| Purpose | Answers, brainstorming, thinking out loud | Delegating work to Claude |
| Size of request | Fits in a few exchanges | Multi-step, or touching more than one file, file type or app |
| Kind of request | A question, explanation, brainstorm or gut check | Something described as a task rather than a question |
| What goes in | An uploaded file, pasted text or a description of the situation | Multiple files, a whole folder, or a file plus connectors to apps |
| What comes out | An answer | A deliverable such as a doc, deck, spreadsheet or CSV |

The row on inputs is a tendency and not a strict rule. Lau says chat probably handles a single input fine for the most part, but he advises experimenting anyway. On frequency, he accepts one-off tasks in Claude Cowork while calling recurring ones the sweet spot, since they can be scheduled to run before you are at your desk.

His "daily briefing" sits in the right-hand column. It draws on two apps, Slack and Gmail, and runs each morning at 6am. Claude Cowork goes through his unread emails and chosen channels, sorts them into buckets and delivers a short report. That report holds a TLDR (short summary), flagged emails grouped by type, summaries of channels, and overnight product-related incidents that could have affected marketing.